# Reading a status table row by row

The figures below are invented. They show a Claude-powered support agent under `/claude-api hillclimb`, graded by an LLM judge at a low rep count. The team wants the agent to call an order-lookup tool. Train cases are those the analyzer reads, and test cases measure the outcome.

| Variant | Train | Test | Lookup-call rate |
|---|---|---|---|
| baseline | 0.58 | 0.56 | 31% |
| v1 | 0.66 | 0.63 | 62% |
| v2 | 0.62 | 0.67 | 64% |
| v3 | 0.84 | 0.83 | 64% |

The last column is a leading indicator. It answers "did the mechanism engage," while the scores answer "did it help," so the two are tracked apart.

**v1.** The call rate doubled and both splits rose. The wiring probe before the loop had shown only that the tool can work, and the rate shows that it fired in this round.

**v2.** Test went up while train went down. With few reps this counts as noise, and the change is kept only if a second run repeats the pattern. Had two rounds tied, the later one would be preferred.

**v3.** Assume that v2's pattern repeated and v2 was kept. The score then moved sharply with an unchanged call rate, which points to noise or a harness artifact. The cause must be identified before another change goes on top. Because a model judge produced an implausibly large jump, the concern is also written as a one-line `suspicious` string in v3's `summary.json`. It travels with that variant, and the full report viewer marks it with a warning badge.